A patient advocate named Lionel sits on a committee reading a draft trial protocol. He asks whether volunteers can walk away whenever they like, and whether doctors may drop volunteers casually. The NIH/FDA clinical trial protocol template in Anthropic's anthropics/healthcare repository speaks to both points in Section 7.2, Participant Discontinuation/Withdrawal from the Study. It tells authors to note that participants may withdraw voluntarily from the study, or discontinue the study intervention (the drug, biologic or device being tested), at any time. It then adds a limit on the research team's side: investigators should seek to minimize participant discontinuation/withdrawal from the study except for safety reasons. The template's example wording for the first point reads, "Participants are free to withdraw from participation in the study at any time upon request."